Counting the messages whose role is `assistant` in an agent's conversation history produced the value 3, which a November 24, 2025 Claude Cookbook tutorial labeled as total API calls to Claude. The Python code printed that count beside the token total and elapsed time:

```python
print(
    f" Total API calls to Claude: {len([m for m in conversation_ptc if m['role'] == 'assistant'])}"
)
print(f" Total tokens used: {total_tokens_ptc:,}")
print(f" Total time taken: {elapsed_time_ptc:.2f}s")
```

A separate comparison table showed 4 calls for the same approach. The `claude-sonnet-4-6` agent being measured used Programmatic Tool Calling (PTC), where Claude invokes tools from code in the code execution environment.